**How to add an icon to a Claude Desktop extension (MCPB)**

An MCP Bundle (`.mcpb`) packages a local MCP server and its `manifest.json` for single-click installation in Claude Desktop. A bundle is valid with no icon, but adding one is recommended. These steps assume the stdio MCP server is already written.

1. **Export the image as a PNG with transparency.** Aim for 512×512px, the recommended size. The smallest size that meets the requirements is 256×256px.

2. **Choose the name and location.** The standard choice is a file called `icon.png` in the root of the bundle. A custom path is also allowed, as long as you specify it.

3. **Generate the manifest if you don't have one yet.**

   ```bash
   npm install -g @anthropic-ai/mcpb
   mcpb init
   ```

4. **Reference the icon in `manifest.json`.** Placing the file and referencing it are both part of the job, whether you use the bundle root or another path.

5. **Add variants if you want them.** A bundle can supply multiple icons for different sizes and for light and dark themes. The icons section of the MCPB Manifest Spec gives the variant syntax and best practices. That spec, which defines every manifest field, is in the `modelcontextprotocol/mcpb` repository on GitHub, whose `examples` directory contains real manifests to compare with yours.

6. **Pack and test.**

   ```bash
   mcpb pack
   ```

   Double-click the generated `.mcpb` file to install it in Claude Desktop. Claude Desktop runs on macOS and Windows, so test on both even if you develop mainly on one.